**The timer ran out: is it safe to clean up?**

A product-photography service has an agent resize hundreds of images on a self-hosted Claude Managed Agents server. Its worker waits up to 5 minutes for the results, downloads what is listed and deletes the session, treating a timeout exactly like success.

The worker is waiting for `session.files_synced`, a preview event that needs the `self-hosted-files-2026-12-09` beta and marks the end of copying a turn's outputs. A timeout is ambiguous. The turn may have changed no outputs, in which case the event never arrives, or the server might still be copying. Deleting a session deletes its outputs, so the timeout path needs its own handling: the worker checks that it has every file, for example by comparing its downloads with the images that it requested, before it deletes the session.